How much of the warehouse API will Claude reach once it has the key? A Go developer at a toy distributor assumed that Claude would only issue GET requests, and wants to confirm before connecting the API to Slack.

The assumption is wrong. A credential in a Claude Tag Bundle can be used by Claude with every HTTP method, and it covers every path unless the request that adds it includes path prefixes.

To add one through the Claude Tag API (beta, Claude Enterprise organizations only), send three things: a name (`display_name`), the service's hosts (`allowed_hosts`) and an `auth` object that holds the secret. In the Go and C# SDKs, that object is called `Auth`. Path prefixes narrow which paths are covered. Anyone who can work with Claude where the Bundle is attached can have Claude use the credential, so the key should carry only the access that Claude needs.